A Zoom Server-to-Server OAuth app is set up in four steps, according to the authentication-flows guide in the partner-built Zoom plugin:

1. Go to the Zoom App Marketplace (marketplace.zoom.us), then Develop, then Build App.
2. Select Server-to-Server OAuth.
3. Note the Account ID, Client ID and Client Secret.
4. Add the required scopes, which are the permissions the app requests. The guide's examples are `meeting:write:admin` and `user:read:admin`.